The string `meeting:read:list_meetings:admin` breaks into four colon-separated parts: the service `meeting`, the action `read`, the data claim `list_meetings` and the access level `admin`. Other services include `webinar`, `user` and `recording`, and the remaining actions are `write`, `update` and `delete`. Data claims name a data category such as `participants` or `settings`. Access can also be `master`, or left empty for the user level. The Zoom plugin's zoom-oauth skill (anthropics/knowledge-work-plugins) writes the pattern as `<service>:<action>:<data_claim>:<access>`, the format of Zoom's granular OAuth scopes for new apps.